**Q: I administer our Claude Enterprise org. If I never touch the Fable 5.2 setting, it stays disabled and our defaults stay on Fable 5.1, correct?**

Only at first. On Enterprise plans, Claude Fable 5.2 stays off until an admin enables it, but two automatic changes happen seven days after launch:

- Fable 5.2 is added to every role that has any Fable model enabled, such as Fable 5.1 or Fable 5.
- Any default set to a Fable model moves to Fable 5.2.

An admin can prevent this by opting out first. In your case, doing nothing means roles with Fable 5.1 gain Fable 5.2 and your Fable 5.1 defaults switch over. To keep things as they are, opt out before the seven days pass.